More time with students is the goal Anthropic attaches to a simple division of labor: Claude produces a first draft of a quiz or lesson, which Anthropic says takes minutes, and the teacher keeps the judgment, checking the work, making changes and choosing what suits the class. Anthropic describes this workflow for US K-12 educators using Claude for Teachers.